**Why a `tool_reference` block does not break prompt caching**

Location is what decides whether a new tool definition costs a cache hit on the Claude API. A modification to the tool definitions at the start of the prefix invalidates the whole prompt cache. A definition appended to the conversation history leaves the prefix as it was. The second route uses a `tool_reference` block, and it is the way the tool search tool loads the deferred tools that it discovers.